**Q: We run a platform on the Claude API. Once we have Enterprise Frontier Safeguards, does every customer we sign up get it too?**

No. Some of your end customers won't be able to get Enterprise Frontier Safeguards (EFS) through your platform, so don't treat it as something every account inherits. Anthropic's customer eligibility rules for EFS come into play when you onboard a customer, and they settle two matters. The first is how you establish that a customer is eligible, for example by applying criteria that Anthropic approved in writing or by checking Anthropic's eligibility list. The second is how you serve a customer who ends up without EFS, which means an unmarked user profile and a workspace without EFS.